**Keeping a conversation going in the Claude Agent SDK**

For a multi-turn conversation in Python, an app on the Claude Agent SDK keeps using one `ClaudeSDKClient` across turns, which fills the role of client-managed Sessions in the OpenAI Agents SDK. For durable resume, the state is backed by disk and the app picks the conversation up with `resume=session_id`. That parameter replaces the OpenAI Agents SDK's `conversation_id`, where the server manages the state.